The `session.status_idle` event in Claude Managed Agents (beta) does not guarantee that output files are already listed. Files that the agent wrote to `/mnt/session/outputs/` go through a brief indexing lag, about 1-3 seconds, before they appear in the Files API's session-scoped `files.list` (the call filtered by `scope_id`). Code that lists outputs right after the event and receives an empty result should retry once or twice.